**`client.messages.create` with adaptive thinking (TypeScript)**

`client.messages.create` in the Claude API TypeScript SDK takes `thinking` and `output_config` alongside the usual fields. The example calls Claude Opus 5.6 with adaptive thinking, summarized thinking text and `high` effort. It then loops over `response.content` and checks `block.type` to choose between `block.thinking` and `block.text`.

```typescript
const response = await client.messages.create({
  model: "claude-opus-5-6",
  max_tokens: 16000,
  thinking: { type: "adaptive", display: "summarized" },
  output_config: { effort: "high" },
  messages: [{ role: "user", content: "What is 27 * 453?" }],
});

for (const block of response.content) {
  if (block.type === "thinking") {
    console.log("Thinking:", block.thinking);
  } else if (block.type === "text") {
    console.log("Response:", block.text);
  }
}
```